**Taking inventory without opening a session**

A team lead onboarding a new hire wants a quick answer to "what add-ons do you have, at which versions, and are they on?" So far she has asked people to describe their setup from memory.

Claude Code has a shell command for this. `claude plugin list` shows installed plugins with each one's version, scope, and status, and it runs outside a session:

```bash
claude plugin list
claude plugin list --json
```

The second form prints the list as JSON, which suits scripts. Two more flags exist: `--available` adds marketplace plugins that aren't installed or are installed only for other projects, and `--data-size` measures each plugin's saved data directory. Both do nothing unless `--json` is passed too. When the new hire tries `claude plugin list --available` and sees no extra entries, the fix is `claude plugin list --json --available`.